Turning off the long-request check is the last resort in the Anthropic TypeScript SDK. The check throws an `AnthropicError` for a non-streaming Messages request with `max_tokens` greater than 21,333. Streaming is the recommended way around it, and reducing `max_tokens` to 21,333 or below also works. If neither is possible, set a `timeout`, in milliseconds. Its size doesn't matter for disabling the check, and it can sit on the client or on the request.

```typescript
const client = new Anthropic();

await client.messages.create(
  {
    max_tokens: 30000,
    messages: [{ role: "user", content: "Hello, Claude" }],
    model: "claude-opus-5-6"
  },
  { timeout: 20 * 60 * 1000 }
);
```